**Q: My provisioning script calls Set Up Slack Channel with a guest policy in `settings`. It's only a setup call, so it can't disturb live Claude sessions, right?**

It can. In the Claude Tag API (beta, Claude Enterprise organizations only), a change to a channel's `guest_policy`, the setting for what Claude does while a Slack guest is present, can end that channel's running sessions. This holds for Set Up Slack Channel just as it does for Update Slack Channel.

The timing matters for scripts. Those sessions end in the background, and the API sends its response without waiting for them. Receiving the response therefore doesn't tell you that the affected sessions have finished ending.